On Windows, a PowerShell script such as `C:\scripts\get-gateway-key.ps1` can supply Claude Code with the key for an organization's LLM gateway proxy, provided the key is all that it outputs. Because the path is written inside a JSON string, its backslashes are doubled. The file to edit is `%USERPROFILE%\.claude\settings.json`, the value is the PowerShell invocation of the script, and the key that holds it is `apiKeyHelper`:

```json
{"apiKeyHelper": "powershell -NoProfile -File C:\\scripts\\get-gateway-key.ps1"}
```